**How to pick scopes for Zoom Contact Center engagements and call control**

These steps follow the granular OAuth scopes reference shipped with the Zoom plugin in Anthropic's knowledge-work-plugins GitHub repository. Start by writing down which Engagements and Call Control endpoints the app will call, then match each to its scope.

**Step 1: Reading engagements.** One scope, `contact_center:read:engagement:admin`, covers getting an engagement, getting its events and getting its survey. To list engagements, add `contact_center:read:list_engagements:admin`.

**Step 2: Changing engagements.** Starting an engagement takes `contact_center:write:engagement:admin`, and updating one takes `contact_center:update:engagement:admin`.

**Step 3: Attachments.** The general engagement read scope is not the one listed for attachments. Getting an engagement's attachments uses `contact_center:read:attachment:admin`.

**Step 4: Recordings.** Two endpoints in two different groups deal with an engagement's recording. Polling the recording's status is an Engagements endpoint, while controlling the recording is a Call Control endpoint:

```
contact_center:read:engagement_recording_status:admin     # poll status
contact_center:update:engagement_recording_control:admin  # control recording
```

An app that does both calls endpoints under both scopes.

**Step 5: The rest of Call Control.** The group has three endpoints in total. Besides recording control, command control of a user needs `contact_center:write:user_control:admin`, and listing a user's devices needs `contact_center:read:user_device:admin`. Each of the three uses its own resource name and a different action: write, read and update.